Working with observability alerts from inside Claude can mean fetching them, changing one, assigning an owner or leaving a comment. A tool named for each of those actions appears in one Claude marketplace listing: `getAlerts` for fetching, `updateAlert` for changes, `setAlertOwner` for ownership and `createOrUpdateAlertComment` for comments. All four belong to the Monte Carlo MCP server, the Model Context Protocol server for Monte Carlo's data & AI observability platform.